**Where to take a problem while building an `.mcpb` extension**

The type of problem decides the destination. A general issue with Claude Desktop goes to Claude support. A question about how the MCP protocol works belongs in the MCP specification repository on GitHub, `modelcontextprotocol/modelcontextprotocol`. A bug in MCPB (the MCP Bundle format for local MCP servers), or an idea for a new MCPB feature, is filed as an issue at https://github.com/modelcontextprotocol/mcpb/issues.